Slower replies and extra search charges on children's dose questions are an expected trade-off in Claude API applications that have web search. Before naming a dose, Claude looks for the product's label and verifies what it found against an official copy, DailyMed being one example. The instruction comes from the medication dosing block, Anthropic's model-specific `<medical_guidance>` text in the system prompt. On Claude Sonnet 5.6 the block narrows the search to medicines that were not prescribed, and a prescribed medicine is handled by deferring to its prescription label.